**Seeding a store before any session runs**

Project conventions can be loaded into a Claude Managed Agents memory store (in beta; it persists between agent sessions) ahead of the first session. Each entry needs a location and some text, for example a commit-message rule saved at `/conventions/commits.md`. The request that adds it is `POST /v1/memory_stores/{memory_store_id}/memories`, which creates a memory at the `path` it is given and leaves existing memories untouched. In Python, with `store` as the target store, the matching method is `memories.create()`:

```python
mem = client.beta.memory_stores.memories.create(
    store.id,
    path="/conventions/commits.md",
    content="Write commit messages in the imperative mood.",
)
```